"Does anything else change?" a reviewer asks on a pull request for a hiking guide app. The change stops sending trail map PDFs to Claude inside each request and uploads them once for reuse, which avoids the encoding overhead.

Besides the code, one data handling status differs between the two routes. PDF support is HIPAA eligible on the `/v1/messages` endpoint, but the eligibility applies only to PDFs sent inline through the Messages API. It does not apply to PDFs sent through the Files API, the upload route in which a request names a document by `file_id`. The two `source` values for a `document` block look like this in Python:

```python
# Inline: the base64-encoded PDF is in the request
{"type": "base64", "media_type": "application/pdf", "data": pdf_data}

# Files API: outside the HIPAA eligibility
{"type": "file", "file_id": file_upload.id}
```

The developer notes the difference in the pull request and merges the Files API version.